The head of a grants office wants her team of reviewers to have Claude under the office's own rules. She wants to pick who is in charge, have seats assigned within the team and keep a limit on what the team spends, without adopting the settings of the office down the hall.

Claude for Government handles this with an organization. An organization is a group of users who share a pool of seats and a set of policies, and it has its own spend caps. Each organization also has its own owners, its own members, its own seat assignments and its own configuration. An agency can create one for each bureau, office or program, so the grants office can be one. Sign-in identity is an exception to this separation: all organizations share the tenant's single sign-on connection, the tenant being the agency's overall deployment.